Some Claude Tag channels have a setting that prevents the API (beta, Claude Enterprise organizations only) from removing them. For such a channel, the fix is to stop managing it in Terraform and ask an organization owner to do the removal in claude.ai. Switching Claude off changes nothing here. You can recognize the case by the failure that the removal produces: a `400` error that carries no error code.